Two founders are building a fitness app where a coach and a client see each other live, inside screens the founders design. The calls are their own product's sessions, not Zoom meetings. They wonder which Zoom tool suits this.

In the partner-built Zoom plugin for Claude, the `zoom-general` skill sends a custom video UI or session app to `zoom-video-sdk`, and says not to route it to the Meeting SDK or to REST meeting links. The skill also sets a limit in the other direction: `zoom-video-sdk` is to be used only when the user is building a custom session product rather than a Zoom meeting. The founders meet that condition. Had they wanted a custom web interface around a real Zoom meeting, the same routing matrix would have named `zoom-meeting-sdk-web-component-view` instead.